**Q: Okay, so the MCP tool ran and returned data. Do I just show that to the user, or is there another step I'm missing?**

There is another step: the result goes to Claude first. In a Model Context Protocol (MCP) application that uses Claude, the MCP client (the bridge to MCP servers) receives the tool's output in a `CallToolResult` and passes the tool result to your application server. Your server then sends it to Claude as part of a follow-up message.

With that result, Claude has the information it needs to write the final answer. For a question like "What repositories do I have?", the response would be something like "Your repositories are...". That answer travels back through your application server to the user.